As a chart name, `mcp-tunnel` refers to chart 2, the Helm chart that MCP tunnels in Claude Enterprise used in the research preview. The same string also serves as the default install name, and Helm upgrade commands for later releases use it, so an install called `mcp-tunnel` isn't necessarily on chart 2. The images give more evidence, because chart 2 uses `mcp-proxy` for its proxy and includes no tunnel client image.